"SDK Architecture Pattern: The Universal Implementation Formula" is a concept guide for the Zoom Windows Meeting SDK. It ships with the Zoom plugin, a Claude plugin for planning, building and debugging Zoom integrations, which lives under `partner-built/zoom-plugin` in Anthropic's knowledge-work-plugins GitHub repository. The guide's central claim is that the Windows Meeting SDK applies one consistent architectural pattern to every feature. It adds that a developer who has understood this pattern can implement any feature just by reading the SDK's `.h` header files.